To learn which genes drive RNA velocity (an estimate of a cell's future state from unspliced and spliced RNA) in each cluster, an analyst ranks the genes by cell type and then reads out the top names. In Anthropic's bio-research plugin (anthropics/knowledge-work-plugins), the scvi-tools skill's reference on veloVI, a deep learning velocity method, does this in two scVelo calls. The ranking comes from `scv.tl.rank_velocity_genes`, and `scv.get_df` with the key `"rank_velocity_genes/names"` retrieves the result.

```python
import scvelo as scv

scv.tl.rank_velocity_genes(adata, vkey="veloVI_velocity", groupby="cell_type")
df = scv.get_df(adata, "rank_velocity_genes/names")
```